A work item, represented in the Claude API's beta by the `BetaSelfHostedWork` object, is a unit of work in a self-hosted environment. Two events put one in the queue: the creation of a session, and the arrival of new messages for a session that has been dormant for a long time. The environment worker polls for this work and executes it in a self-hosted sandbox.